A seventh-grade math teacher needs fresh review problems for his class, and he wants ones that make students think and that he'd be comfortable handing out.

MagicSchool, an AI copilot for educators and students, offers a spiral review tool for this. The tool uses Claude to generate math problems that Anthropic's case study describes as pedagogically sound and intellectually stimulating. The case study presents it as an example of how MagicSchool lets teachers reclaim nights and weekends previously consumed by background tasks.

Founder Adeel Khan said of MagicSchool's experience, "Claude is almost always accurate for K-12 math, and creates the types of problems teachers actually want to use with students." His claim has two limits that matter to the teacher: it says "almost always," and it concerns K-12 math.